**Q: I just installed the Product Counsel plugin from Anthropic's claude-for-legal repo. What do I actually say to get a deeper look at a single feature's risk?**

Use one of the phrasings that the `feature-risk-assessment` skill is written to respond to. Its description names three: "deep dive on this risk", "risk assessment for [feature]" with your feature's name filled in, and "what could go wrong with".

A typed request isn't the only route. The skill is also meant to be used when `launch-review`, the same plugin's broader review of a launch, flags a novel issue. In either case the result is a structured analysis of that one feature or product area, covering what could go wrong, its likelihood, its severity and its mitigations.